**Got a 409 that complains about a skill, though my plugin's name is unique. How do I clear it?**

That is `skill_name_taken` from the Claude Enterprise Plugins API. It applies to plugins in the library marketplace, the one that your organization's first upload creates. One of the skills in your plugin has the same name as an organization skill, and `details.skill_name` in the error tells you which.

You have two ways out. Retry with an upload or a version that contains no skill of that name, or remove the organization skill in claude.ai. A name clash on the plugin itself is a separate error, `plugin_name_taken`.